"Use these if you get stuck" ties a support to difficulty, while "You can use these sentence supports:" offers it universally. The second line is the one Claude is told to write when sentence supports appear at the top of a worksheet for students below proficiency level. This choice of introduction belongs to asset framing, the rule against signaling reduced expectations, in the output contract of `k12-lesson-differentiation`, a skill in Anthropic's `anthropics/k12-teacher-skills` GitHub repository.